"I keep my customers in my head and on sticky notes," says Oluwaseun, who installs garden fencing. He wants his contacts and deals kept in order but has never paid for customer-tracking software. In Anthropic's Small Business plugin, the skill for this is `crm-autopilot`, and it runs without any subscription: when no connector is available, it falls back to a built-in spreadsheet CRM.

If he later adopts a CRM (customer relationship management tool), any one of HubSpot, Monday.com, Salesforce or Zoho CRM opens the connected path, and none ranks above the others. Salesforce is the exception in setup only: the owner adds it as a custom connector, since it is not in the plugin's manifest. Calendar, Notion, RingEx Chat, Trello and Zoom are optional connectors that the skill can use as well.